**Won't `speed: "fast"` just be ignored on Claude Opus 4.8 now?**

*I read that fast mode went away for that model. I assumed my requests would quietly run at normal speed, so I left the field in.*

The field isn't ignored. When Anthropic removed fast mode for Claude Opus 4.8 on November 30, 2026, requests to `claude-opus-4-8` that carried `speed: "fast"`, the setting that asks for fast mode, began returning an error.

Only fast mode was removed, and the model itself remained available. That leaves two fixes. If Claude Opus 4.8 is what you want, take `speed` out of every request to that model. If fast mode matters more, migrate the requests to Claude Opus 5.5 and leave `speed: "fast"` in place.